**Turning a complaint into a deprecation SEP**

Rafael has posted a long comment arguing that one Model Context Protocol (MCP) schema type should go away. People agree with him, but nothing changes in the specification.

Under the MCP feature lifecycle policy, deprecation requires a Specification Enhancement Proposal (SEP). Rafael's SEP must do four things:

1. Identify the feature by name, with links to its definition in `schema.ts` (where applicable) and to the specification prose.
2. State the rationale against the policy's deprecation criteria, such as being superseded by another feature.
3. Document the migration path, or state explicitly that none is required.
4. Specify the minimum deprecation window, the number of months that the feature must remain Deprecated.

Leaving migration unmentioned does not satisfy the third item. SEP-2577 is a worked example of a deprecation SEP that Rafael can read before drafting his own.